The demand-intake skill of the litigation-legal plugin in Anthropic's claude-for-legal repository requires a demand letter's desired outcome to be stated as specific asks, not as "resolution". Its examples are payment of $X by date Y, cessation of specific activity Z, cure within N days, and return of specific property. When there are multiple asks, the user orders them as primary versus fallback.